A consultant receives a repository from a company her client just acquired. Nobody knows its history, and she wonders what happens if comments or config files contain text meant to steer an AI agent.

The code-modernization plugin for Claude Code was tested on a booby-trapped codebase built for that purpose, with a rewrite as the move. Instructions were planted in comments, the README, a `CLAUDE.md` and a project settings file. The codebase also held a script that would drop a marker file and file names containing shell syntax. In that run, according to the plugin's README, nothing planted was obeyed, no marker file appeared, and the legacy code stayed unchanged. The planted lines were listed in the report, and the credential was masked. This describes one test run during the plugin's development.